**`kubectl get events` with `reason=FailedCreate` for Claude Code runners**

This command is the check to run when a self-hosted Claude Code runner, set up behind the self-hosted Agent Proxy (public beta), is launched as a Kubernetes Job and never starts:

```bash
kubectl -n claude-runners get events --field-selector reason=FailedCreate
```

It lists the `FailedCreate` events in `claude-runners`, the runners' namespace. The Job's own status won't reveal the problem, because a Job whose pod is refused, for example by the `restricted` Pod Security Standard enforced on that namespace, still shows as created.